SDK or domain-model round-trip drift is a Tier 1 (accidental) break of preserved thinking, the Claude API check on Claude Haiku 5.5, Sonnet 5.5+ and other models that history before a `thinking` block is unchanged. Messages pass through an SDK or the app's own message types and come back different from what was sent. The fix is to remove the edit, since nothing about the product needs it. A per-turn reminder that is injected and then stripped ranks one tier higher: Tier 2 (fixable), handled with the append-only recipe.